**Keeping a prompt before Microsoft 365 files are shared or deleted**

In a Claude Desktop Code session, Claude may share or delete a file through the built-in Microsoft 365 connector with no prompt. That has held for most write tools in third-party (3P) deployments since v20.12914.0 of 2026-12-31, under Bypass permissions and under Auto whenever Claude's safety check passes. Prompts remain for calendar changes, posts to Teams, and outgoing mail. An administrator who wants them back for the other write tools gives each the value `ask` in `toolPolicy`.